**The Helper script and cloud credentials in Claude Code managed settings**

The **Helper script** on the Enterprise Admin Console's **Connection** page doesn't run on a computer whose Claude Code managed settings set a credential for the organization's cloud provider. `AWS_PROFILE` is one example of such a credential. This condition is additional to the file checks that Claude Code in the terminal makes before running the script, and it applies to organizations that manage Claude Code from the console. Organizations that set a base URL should also review which managed settings conflict with the console.